Routing accuracy is typically calculated as the number of correctly routed support tickets expressed as a percentage of total tickets. A ticket counts as correctly routed when it is assigned to the appropriate team or individual on the first try. The metric is a common success criterion for a Claude ticket router and for systems without an LLM. Industry benchmarks often aim for 90–95 percent, a range that can vary with the complexity of the support structure.